# Checklist: preparing a CI machine for Claude Code plugin evals

Teams can gate plugin changes on the score from `claude plugin eval`, which runs a Claude Code plugin against test cases. Directory trust and the git version both deserve a check before the first unattended run.

**1. Settle directory trust.** On a first run against an untrusted directory, Claude Code needs to ask for approval. If stdin or stdout isn't a terminal, or the job passes `--json`, it can't, and you see "is not a trusted plugin directory, and this run cannot stop to ask you about it". One remedy is to run `claude plugin eval <dir>` once in a terminal and answer the prompt. The other is `--trust-plugin`, suitable when you trust the plugin's code and suite:

```bash
claude plugin eval ./plugins/formatter --json --trust-plugin
```

**2. Verify git.** If git is installed, the copy on `PATH` must be 2.31 or later. A machine with no git at all runs evals normally.

```bash
git --version
```

With an older git, the command prints a message containing "is too old for claude plugin eval", runs no case, and exits 1. Install git 2.31 or newer and rerun. The check exists because Claude Code disables git hooks, credential helpers and other programs that a repository's git configuration can start, and it does so through environment configuration (`GIT_CONFIG_COUNT`) that older git ignores.

**3. Verify the Claude Code version.** The command needs v2.1.269 or later. Before v2.1.283 it didn't check git's version, so a suite on an older git ran with those hooks and helpers left on. On such a build, the absence of an error doesn't show that git is new enough.

```bash
claude --version
```